**Q: Quick check: qpdf's way of taking the password off a PDF still needs me to supply the password, doesn't it?**

It does. The pdf skill's REFERENCE.md in Anthropic's anthropics/skills repository marks its qpdf command for removing password protection as "requires password". You pass the known password with `--password=`, add `--decrypt`, and name the encrypted input and the decrypted output. The general pattern is `qpdf --password=<password> --decrypt encrypted.pdf decrypted.pdf`. The example below uses `secret123` as the password:

```bash
qpdf --password=secret123 --decrypt encrypted.pdf decrypted.pdf
```

This command reads `encrypted.pdf` and writes the unprotected copy to `decrypted.pdf`.